**Assessments, icebreakers, and flashcards as sample uses**

Formative assessments, zero-prep icebreakers, and personalized flashcards appear together as sample uses on one Claude marketplace page. Each belongs to a different person: a teacher designs the assessments, a manager runs the icebreakers, and a student creates the flashcards. These three example users are named in the listing for Kahoot!, the plugin whose tagline is "Create kahoots instantly".